Real-time, security-sensitive Zoom integrations benefit from getting events with less delay than webhooks and without exposing an endpoint. A persistent WebSocket connection provides both, in exchange for setup that is more complex than the webhook approach. The `zoom-general` reference skill in the partner-built Zoom plugin for Claude (`anthropics/knowledge-work-plugins`) lays out this trade-off and names the matching option `zoom-websockets`.